**Model deprecations pairs status with retirement commitments**

The Model deprecations page puts two kinds of information side by side for every Claude model: lifecycle status and retirement commitments. Its URL is https://platform.claude.com/docs/en/about-claude/model-deprecations. Claude Opus 5.5 shows what each kind looks like. Its status is "Active (legacy)", and its retirement commitment reads "Not sooner than September 22, 2027", which sets an earliest date and does not announce a fixed retirement day.